**Token issuer** is a selector in the Claude Console's **Connect workload** wizard, used with the **Microsoft Entra** tile when setting up Workload Identity Federation for Azure workloads. Choose **v1 (sts.windows.net)** when the workload's Entra tokens are v1.0, and **v2.0 (login.microsoftonline.com)** when they are v2.0. The selector defaults to v1, so a setup that uses v2.0 tokens has to change it. A decoded token's `ver` claim shows the version.